Math teachers working anywhere in the K-12 range, from kindergarten to grade twelve, often need diagrams that are ready to put in front of students. A plugin in the Claude marketplace addresses this need by letting educators produce such classroom-ready math visuals inside Claude itself. The plugin is named Coteach, and its intended users are K-12 math educators.